An encrypted, access-controlled backend is the right home for the state of any configuration that manages Claude Managed Agents with the beta Anthropic Terraform provider. The reason lies in what gets recorded. An agent's system prompt, the content of memories and skill files written inline are all saved as plain text in Terraform state.